**Q: I'm new to buying software through a cloud provider. I saw that Claude Platform on AWS comes with "commitment retirement." What am I actually getting with this product, and what does that phrase mean?**

You get the full set of Claude Platform features together with three things from the AWS side: AWS authentication, AWS billing, and AWS commitment retirement. Anthropic's changelog sums it up in one line: "Get the full set of Claude Platform features with AWS authentication, billing, and commitment retirement."

Commitment retirement means that what you pay for Claude Platform on AWS counts toward the commitments you already have with AWS. The charges appear on a single AWS invoice. Authentication is handled through AWS IAM.